**For redundancy I was planning to have two of my workers connect to the same Zoom RTMS stream at once, so one can act as a backup. That should work, shouldn't it?**

It won't. According to the zoom-rtms skill in the partner-built Zoom Plugin, Zoom Realtime Media Streams (RTMS) permits only one connection per stream. When a new connection arrives, it kicks out the one that already exists, so your second worker would displace the first instead of running beside it. The skill's advice is to track active sessions in your implementation so that duplicate join attempts are prevented. Both points, the single-connection limit and session tracking, appear among the skill's critical gotchas, which it describes as the most common RTMS issues.